On a whiteboard at a property-management company, a developer has drawn two boxes labeled "cheap model" and "smart model" for a tenant maintenance assistant. The arrow between them has been erased three times, because nobody knows which way the work should flow.

Claude Platform calls this pairing of a lower-cost model with a frontier model a multimodel strategy, and two patterns are common. In the first, an executor escalates hard decisions to an advisor. In the second, an orchestrator delegates bulk work to lower-cost workers.

What travels along the arrow tells them apart. If the assistant handles requests itself and passes up only a difficult call, such as whether a leak is urgent, that is executor and advisor. If one model hands out hundreds of tickets for summarizing, that is orchestrator and workers. Either way, the goal is that most tokens are billed at the lower rate.